**A token was sitting in one of our tool descriptions. We've removed it. Can we inspect Claude's thinking blocks and delete only the ones that mention it?**

You can't, because the inside of a thinking block can be neither read nor edited, and any block might repeat the text. The rule on Claude models with preserved thinking, such as Claude Fable 5.1, is to delete every `thinking` and `redacted_thinking` block after the first place the removed text appeared. Text that was in `system` or `tools`, like yours, means all of them. The same rule covers personal data and injected instructions.

Sending `"drop_block"` doesn't do the job, as those blocks would remain in your stored history. After the deletion, the conversation continues without that reasoning.